**I'm porting a long-document summarizer from Claude Sonnet 4 to Claude Sonnet 4.6. I figured I must carry over the 1M context beta header and budget for a surcharge. Correct?**

Neither applies. When the 1M token context window beta was retired for Claude Sonnet 4.5 and Claude Sonnet 4 on April 30, 2026, Anthropic pointed developers to Claude Sonnet 4.6 or Claude Opus 4.6, which included the 1M context window at standard pricing with no beta header required.

Keeping `context-1m-2025-08-07` on the old models doesn't help either. After that date the header had no effect on Claude Sonnet 4.5 or Claude Sonnet 4, and requests beyond their standard 200k-token context window returned an error. Change the model and drop the header.